# Worked example: moving an admin script to Anthropic TypeScript SDK 1.24.0

A team runs a TypeScript service that receives webhooks, deletes old skills and Message Batches, manages Admin API keys and pulls cost reports. It was written against SDK 1.21.0 and is being moved to 1.24.0.

**Webhooks.** The handler reads the session's identifier like this:

```ts
const sessionId = event.data.id;
```

Version 1.21.0 (2026-12-14) had already deprecated `data.id` and added named resource IDs such as `session_id` to webhook event data. The team switches:

```ts
const sessionId = event.data.session_id;
```

**Delete logging.** The service logs `id` from each delete response, a field that 1.21.0 deprecated. The team now logs `skill_id` for a deleted skill and `message_batch_id` for a deleted batch. It also checks its other delete calls, since 1.23.0 (2026-12-18) applied the pattern to Claude Tag delete responses and 1.24.0 (2026-12-21) to still more.

**Admin API keys.** The service uses what 1.21.0 added: listing, reading, updating and deleting Admin API keys, filtering the API key list by type and principal, and `key_type`. The delete step has to go, because 1.24.0 removed the endpoint that deletes Admin API keys.

**Reports.** The monthly job relies on the chat and session tags and the Claude Meetings product filter that the usage and cost reports gained in 1.21.0. The upgrade also brings in 1.23.0's addition of Claude Science to the product filter, so the team adds it to the job.